**Q: The MCP server's owner says they "can't be sure" what else listens on the port we need for workload authorization grants. Can I allow the host anyway?**

No, stop there. Setting up workload authorization grants (beta) on self-hosted Claude Managed Agents is the operator's job, done once for each MCP server. It starts with the owners of the authorization server and the MCP server configuring their servers to accept grants. Before you allow any hosts, both owners have to confirm that no port needed for grants has a service that trusts requests from your network.

If either one can't confirm, the standard steps don't cover your case. The documentation in your release's archive describes other ways to protect that service.